**Two members delete their accounts, one is recorded**

Imagine two members who each deleted their account after November 13, 2026. The first had an email address on a domain that the parent organization had verified, and the second did not. Only the first deletion was recorded. Sign-outs and sign-ins by email link or social login followed the same condition, while SSO sign-ins were logged as they had been. This was the narrowed rule for account activities in the Compliance API Activity Feed.